**Choosing between subagents and workflows by scale**

The number of agents in a job decides which Claude Agent SDK mechanism fits. A few delegated tasks per turn work well as subagents, which are separate agent instances spawned by the main agent. Once a run has to coordinate dozens or hundreds of agents, the orchestration belongs in a script that the runtime executes outside the conversation context. That approach is called a dynamic workflow, and it is reached through the `Workflow` tool, available from TypeScript Agent SDK v0.3.149 onward.